# Questions and answers: testing a Claude Tag gateway connection

A gateway is a service your organization runs so that Claude Tag can reach internal systems with a short-lived identity token. It is one kind of federated connection.

**I tested in a direct message with `@Claude` and got HTTP 403. Why?**

Look at the reason. If it begins with the text below, the request came from a personal session.

```text
request blocked: federated connections work only in agent sessions
```

A direct message with `@Claude` is a personal session and runs under a person's own account. Federated connections function only in agent sessions, such as a Slack channel. Repeat the test from a new thread in a Slack channel where the connection applies.

**What should the test look like?**

Ask for a small read through the gateway from that new thread:

```text
@Claude call GET /list-services on https://gateway.example.com and tell me what it returns.
```

**How do I confirm the result on my side?**

When your gateway logs subjects and decisions, find the request and check two things: the token passed every check, and its subject starts with the **Subject prefix** you copied from the **Connect a gateway** dialog.

**Where does the token get added to the request?**

Agent Proxy attaches it at the network boundary, which is outside the sandbox.

**Can I use the gateway in a thread that was open before I connected it?**

Yes. Only new threads pick up the connection without prompting, so in a running thread, ask Claude to use the gateway and give its address. Should Claude still not see the gateway, send `@Claude !restart` in the thread. Claude carries on from a fresh session that has your organization's current configuration.